**`cache_control` in two positions**

`cache_control` switches on prompt caching in the Claude API, and its position decides the mode. As a top-level request parameter it gives automatic caching, the recommended mode. As a key on an individual content block it gives manual cache control, meant for fine-grained control. In the Python SDK:

```python
import anthropic

client = anthropic.Anthropic()

# Automatic (recommended)
client.messages.create(
    model="claude-opus-5-6",
    max_tokens=16000,
    cache_control={"type": "ephemeral"},
    system="You are an expert on this large document...",
    messages=[{"role": "user", "content": "Summarize the key points"}]
)

# Manual
client.messages.create(
    model="claude-opus-5-6",
    max_tokens=16000,
    system=[{
        "type": "text",
        "text": "You are an expert on this large document...",
        "cache_control": {"type": "ephemeral"}
    }],
    messages=[{"role": "user", "content": "Summarize the key points"}]
)
```